**Letting someone sign in to the Claude Console from the AWS Console**

Signing in to the Claude Console from the Claude Platform on AWS service page in the AWS Console uses the AWS Console federation flow, and an IAM permission controls who may do it. That permission is tied neither to a workspace ARN nor to an API route, so its policy statement must use `Resource: "*"`. The action to grant, under the `aws-external-anthropic` prefix, is `AssumeConsole`.